A legal operations manager has to explain to her department head why one external lawyer appears above another in a ranked list. She needs to know what feeds the ordering.

The list comes from TopCounsel by The L Suite, a Claude marketplace plugin that recommends outside counsel, meaning lawyers hired from outside the company. The L Suite, a community of in-house counsel, calls its ranking algorithm proprietary and says what drives it:

- overall aggregated member sentiment
- the speaking engagements and content of each outside counsel
- evidence of expertise provided by outside counsel
- outside counsel interviews
- other internal datasets

She can therefore report that, according to The L Suite, the ranking combines the pooled views of its members with material about the lawyers and from them, including evidence they supply themselves. This account of the inputs is The L Suite's own claim.